**Decision guide: matching a request to the AdWhispr Ads & Marketing Agent plugin**

*Step 1: Check whether the plugin fits.* The Claude marketplace listing for AdWhispr Ads & Marketing Agent says to use it when someone wants to check campaign results, find wasted spend, pause or resume a campaign, change a budget or targeting, or launch a new campaign. Questions about who the competitors are and which ads are working also belong here.

*Step 2: Check whether the request matches one of these more specific cases.*

**If two competitors are named, or the question is how two brands compare,** the listing points to `brand-vs-brand`. This item lays two brands' ad strategies next to each other on four measures: ad volume, longevity, format mix, and the angles each brand leans on.

**If the goal is to advertise on ChatGPT or run OpenAI ads,** the matching item is `chatgpt-ads`. From chat, it launches and manages ChatGPT ads, which the listing also calls OpenAI Ads. These are chat-card ads that appear inside ChatGPT and use context-hint targeting.

**If the accounts belong to several clients,** `agency-multi-account` is the item built for that. One chat shows every connected account, and each client's performance is reviewed in turn. Approved changes are then applied account by account, and the listing says this happens without mixing the accounts up.